**How to start a human-agent team, following Jaime DeLanghe's advice**

Jaime DeLanghe, Chief Product Officer at Slack, spoke with Anthropic for its article "Turning conversation into knowledge: how Slack builds human-agent teams." A human-agent team pairs people with AI agents, which take on production work such as drafting and summarizing and hand the results to a person for review. Her advice for building an effective one was to start soon but start small. The steps below arrange that advice and two related points from the article.

1. **Gather a group in one place.** Bring a group of people into a shared channel with Claude.
2. **Equip them equally.** Give everyone in the group the same set of resources.
3. **Let them work.** The article says that, if Slack's experience is any guide, what the group builds will spread on its own.
4. **Aim at the workflow itself.** For organizations trying to implement these teams, DeLanghe's biggest piece of advice was to reimagine every workflow. In her words: "We're going to have to figure out how to change the ways that we're working, not just do more of the same kind of work faster. And that is going to be a team sport."
5. **Read usage numbers with restraint.** Usage metrics, such as token usage, serve as a pulse check in the article's recommendation. They are not proof of value, because activity shows only that people are adopting the tools and leaves open whether the adoption is working.